Fast mode requests (`speed: "fast"`) to a supported Claude model, such as Claude Opus 5.5, can succeed at fast speed or be turned away for load. When the request runs at fast speed, the response's `usage.speed` field is `"fast"`. When it exceeds fast mode's rate limits, its ramp limits (which can be hit after a sharp increase in fast mode usage), or its capacity, the API returns a `429` or `529` error.